`.github/pull_request_template.md` is the pull request template of anthropics/claude-cookbooks, the GitHub repository of the Claude Cookbooks, which provide code and guides for developers building with Claude. Under the heading "Pull Request", the template is divided into five sections. In order, they are Description, Type of Change, Cookbook Checklist (if applicable), Testing, and Additional Context. The last of these is the place for other context, screenshots, and links to related issues, documentation, or discussions.